# Design note: taking MCP App supersession to production

Our MCP App widget represents one piece of state, a cart, and Claude mounts a fresh iframe for every call to its tool. We use supersession: copies trade a server-minted key over a `BroadcastChannel`, and any copy with a younger sibling sets `superseded`. The code is TypeScript on `@modelcontextprotocol/ext-apps`.

**Silence toward siblings before the key is known.** The channel handler discards empty messages and those stamped with our own `instanceId`. It also discards everything until `keyFinalized` is true, because replying sooner would broadcast an undefined key.

```ts
channel.onmessage = (ev) => {
  const msg = ev.data;
  if (!msg || msg.instanceId === instanceId) return;
  if (!keyFinalized) return;
  // reply, record the sibling and recompute superseded
};
```

**Silence toward Claude after losing.** Winning or losing matters only if losers stop communicating with Claude. All uses of `app.sendMessage` and `app.updateModelContext` sit behind `if (superseded) return;`, and so do the click handlers that lead to them.

**Cases the basic election leaves open.** A production widget has to plan for four things: how far the channel reaches under a fixed `ui.domain`, a server key that shows up late, caching of the key across remounts, and requests that a custom `postMessage` bridge would drop.

**Scoping under a fixed domain.** If we set `_meta.ui.domain` on the resource and still want one election per conversation, we must supply the scope ourselves. Claude puts no conversation ID in `hostContext`, and the tool-call arguments lack one as well. The server would generate a scope key, such as a UUID minted once per client connection, and send it in the tool result's `structuredContent`. The widget would add that value to the end of its channel name.